**The `/context` command in Claude Code**

`/context` was added in Claude Code 1.0.86, released August 22, 2025. Its purpose was to help users debug context issues on their own, in a self-serve way. It is a slash command typed inside Claude Code:

```
/context
```

A later release, 1.0.126 (September 26, 2025), enabled the command for Bedrock and Vertex.